Disk space needs watching after you roll a self-hosted Claude Managed Agents deployment back to a previous release. The reason is that idle sessions hold on to their `/workspace` files during this period, no matter how long they have gone unused. The feature that normally deletes those files after a set idle time was switched off as part of the rollback. That feature is idle cleanup, and the files stay until its limit is applied again.